**Scoring relations as well as entities**

Anyone who wants a score for extracted edges will not find one in the notebook of the Claude Cookbook's knowledge graph guide, since its evaluation cell covers entities alone. Relation scoring is done separately, and the result needs careful reading. An edge counts as a match when its two endpoints, source and target, agree with gold, however the predicate is phrased. Treat the resulting relation recall as a ceiling on the true value. The tool is the standalone script `eval_extraction.py`, launched from the root of the repository:

```bash
uv run python capabilities/knowledge_graph/evaluation/eval_extraction.py
```